**Q: I saw a Code with Claude session listed about PostVisit AI. Was Claude just the doctor's coding helper, or did it end up inside the product too?**

It was both. The Code with Claude session on claude.com about PostVisit AI describes a practicing cardiologist who built a working patient follow-up platform in 7 days. According to the session's description, the cardiologist built clinical workflow tools for two stages of care, pre-visit and post-visit. Claude held two roles in that work. It was the coding partner that helped write the software, and it was also the AI embedded in the tools themselves.